Refusals are a case to plan for in every migration to Claude Opus 5.6. The checklist item for Messages API code has two parts: plan for refusals, and set up a fallback. It carries no restriction by starting model, so it applies if you come from Claude Opus 5.5, from an earlier Opus model, or from Claude Sonnet 5 or later.